The Admin API's sign-out-everywhere request (`POST /v1/organizations/users/{user_id}/sign_out`, in beta for Claude Enterprise) is sent with one organization's key, but its effect on sessions is account-wide. It reaches the person's whole Claude account, so sessions in other organizations they belong to end too, along with sessions on an individual plan. OAuth tokens are the exception: only those issued for the calling organization are ended.